# How to load a project plugin and a shared plugin together (Claude Agent SDK, TypeScript)

A plugin is a directory that adds skills, agents, hooks or MCP servers to a Claude Code session. The Claude Agent SDK can load several plugins in one session, and they can live in different places on disk. This guide combines one plugin kept with a project and one kept in the user's home directory.

**Step 1: give each plugin its own entry.** The `plugins` option is a list. Every entry has `type: "local"`, the only type the SDK accepts, and a `path` of its own.

**Step 2: build the home-directory path in full.** The SDK doesn't expand a tilde, so a path such as `~/plugins` won't be turned into a home-directory location. Use Node's `os` and `path` modules instead.

**Step 3: read the init message.** This is the system message with subtype `init`, and its `plugins` list shows what loaded.

```typescript
import { query } from "@anthropic-ai/claude-agent-sdk";
import * as os from "node:os";
import * as path from "node:path";

for await (const message of query({
  prompt: "Hello",
  options: {
    plugins: [
      { type: "local", path: "./local-plugin" },
      {
        type: "local",
        path: path.join(os.homedir(), ".claude", "custom-plugins", "shared-plugin")
      }
    ]
  }
})) {
  if (message.type === "system" && message.subtype === "init") {
    console.log("Loaded plugins:", message.plugins);
  }
}
```

Step 3 matters because a missing directory doesn't stop the run. When a plugin path doesn't exist, the SDK skips that plugin and carries on with the session, leaving the plugin out of the `plugins` list. If `shared-plugin` isn't present on a teammate's machine, the agent still runs there, and the logged list lacks that plugin.